Hye-jin works on a library catalogue service written entirely in Java. She has been asked to let AI applications search the catalogue, and her lead wants one line in the design review on how the official Java library is rated against the other languages.

The library she needs is the official Model Context Protocol (MCP) Java SDK, kept at github.com/modelcontextprotocol/java-sdk with documentation at java.sdk.modelcontextprotocol.io. In the 2026-07-28 MCP documentation it is Tier 2, and it is the only SDK in that tier. Tiers reflect feature completeness, protocol support, and maintenance commitment. Seven SDKs are Tier 1, and PHP and Kotlin are Tier 3. Like every official SDK, the Java one can create an MCP server that exposes tools, resources, and prompts, so it suits the catalogue work. Hye-jin should confirm in its documentation which protocol revisions it supports.